Structured outputs carry stable status on seven platforms. The feature makes Claude's response follow a JSON schema included in the request, and it is stable on:

- Claude API
- Microsoft Foundry
- Claude Platform on AWS
- Amazon Bedrock
- Amazon Bedrock (bedrock-runtime)
- Claude Models on Google Cloud (Anthropic managed)
- Claude Models on Google Cloud (Google managed)

The request also has to name a model that supports the feature.